An inventory assistant lets Claude both browse supplier sites and call a custom stock lookup tool. One shared function builds all the replies. When it labels none of them, browsing replies are rejected, and when it labels all of them, the stock lookup replies are rejected.

The label must depend on which call is being answered. With the browser use tool (`browser_toolset_20260801`) on the Claude API, a call to one of the toolset's tools, such as `left_click`, is a member call. Its `tool_result` must echo exactly `"toolset_name": "browser"`:

```json
{
  "type": "tool_result",
  "tool_use_id": "toolu_01EgTXj1FjE2FCTt2zNFWLao",
  "toolset_name": "browser",
  "content": [{ "type": "text", "text": "Clicked element ref_5." }]
}
```

Omitting the field or sending another value causes an `invalid_request_error`. Putting `toolset_name` on a result whose call wasn't a member call causes the same error, so the stock lookup results must leave the field out.